`.addEvent(...)` on the `EventSendParams` builder attaches an event, such as a user message, to a request bound for a Claude Managed Agents session in the Java SDK's beta namespace. The message is a `BetaManagedAgentsUserMessageEventParams` whose text is set with `.addTextContent(...)`.

```java
client.beta().sessions().events().send(session.id(), EventSendParams.builder()
    .addEvent(BetaManagedAgentsUserMessageEventParams.builder()
        .addTextContent("Review the auth module")
        .build())
    .build());
```

The session's event stream must already be open when this runs, because it delivers only events that occur after it opens.